**Worked example: one export file through Claude for Manufacturing setup**

Suppose a supervisor is running the `onboarding` skill of the Claude for Manufacturing plugin and has reached Step 3. The skill does not ask for a connection to the MES. It works from the folder where the plant's scheduled exports already land.

Claude lists the folder and reads the headers of a file named `mes_downtime.csv`. Following the skill's sample wording, it asks: *"`mes_downtime.csv` looks like downtime events from the MES — asset, start, end, minutes, reason code. Is that right?"* The supervisor says yes, so Claude records the identity along with the file's refresh cadence and coverage window. Claude could not have relied on the headers alone. In the skill's words, "a file identified wrong is worse than a file not identified, because it will be joined."

Next the supervisor drags a second file into the conversation. This counts as a valid first-run source. Claude confirms its identity the same way but records its cadence as **manual, not scheduled**, and explains the consequence: a scheduled skill such as `morning-plant-pulse` needs a scheduled export or a live connector. The way to move from manual to scheduled is an export request specification, a written definition of the export the plant should produce.

Step 4 then tests how the sources' timestamps fit together. After capturing each source's timezone and whether its timestamps are zone-aware or naive, Claude runs the offset self-check. It picks one event recorded in two systems, converts both timestamps with the declarations the supervisor just gave, and reports the observed skew. If the two converted times differ at all, the skew is non-zero, which means the declared time configuration is wrong.